**Q: The scheduled reviewer pattern depends on resuming the previous session. What happens the very first time, when there's nothing to resume?**

The first review runs cold. In the Claude Cookbook's scheduled repository reviewer recipe for the Python Claude Agent SDK, `resume` is `None` on that run, so the agent reads the whole repository and answers with the first-review schema.

```python
first = await run_review(
    repo=REPO_DIR,
    label="run-1",
    prompt=FIRST_PROMPT,
    schema=FIRST_REVIEW_SCHEMA,
    max_turns=FIRST_RUN_MAX_TURNS,
)
```

`run_review` is the recipe's runner, and its `resume_session_id` argument defaults to `None`, which is why the call omits it. The cold run ends with three things: a verdict, a set of finding ids, and a `session_id`. Keep that `session_id`, because the next scheduled run resumes it.